Managed identity and Entra Workload Identity are the two paths for federating an Azure workload with the Claude API. A managed identity serves VMs, VM Scale Sets, App Service, Functions and Container Apps. Entra Workload Identity serves Azure Kubernetes Service (AKS). The token presented to Anthropic has the same key contents on either path: the tenant-specific Microsoft Entra issuer, plus the managed identity's object ID in both the `sub` and `oid` claims. The paths differ only in how the workload obtains that token.